**Decision guide: which reference answers a review board's question about Claude Opus 4.8?**

Before approving Claude Opus 4.8 for a product, reviewers tend to ask about three separate things. Each has its own reference, and choosing by subject saves time.

*If the question is about safety*, open the system card. A system card is the document that records a model's safety evaluations and the decisions made about deploying it. The one for Claude Opus 4.8 is hosted on anthropic.com rather than on the Claude Platform documentation site: https://www.anthropic.com/claude-opus-4-8-system-card.

*If the question is about the prompt behind Anthropic's own chat products*, the system card is the wrong choice, even though the names sound alike. The system prompt page is a different document. It shows the prompt that Claude Opus 4.8 uses on claude.ai and in the Claude apps, whereas the system card deals with evaluations and deployment decisions.

*If the question is how long the model will be around*, go to the Model deprecations page: https://platform.claude.com/docs/en/about-claude/model-deprecations. It gives the lifecycle status and retirement commitments for every Claude model, so it serves equally well for any other Claude model under review. Claude Opus 4.8, released May 28, 2026, has the status Active (legacy) and will be retired not sooner than May 28, 2027. It remains available, but Anthropic suggests considering a migration to Claude Opus 5.6, the current Opus model.

| The reviewer asks | Reference |
| :-- | :-- |
| How was safety evaluated, and what was decided about deployment? | System card |
| What prompt does the model use on claude.ai and the Claude apps? | System prompt page |
| Is the model still supported, and what is the retirement commitment? | Model deprecations |